Starting a deploy on Render and then looking into it can both be handled by an AI app or agent working from natural-language requests. The tools involved are `trigger_deploy`, `list_deploys` and `get_deploy`, and their use is confined to the workspace that the user selected. They are part of Render's official MCP server, offered in the Claude marketplace as the Render connector.